**Customer believes Anthropic's approval switched ZDR on**

*Account manager:* An end customer of our Claude-based product wrote, "We're approved, so we have zero data retention (ZDR) now." Are they right? They also serve Claude to their own customers.

*Answer:* Not yet, unless you've already moved their traffic. Approval makes them eligible, but ZDR starts only when your platform sends their requests through the workspace with ZDR, which you do once their user profile's status is `active`. Tell them this explicitly. Correct the scope too: ZDR covers only their internal use. Requests that come from serving Claude to their own customers stay in your workspace with 30-day retention, even after the internal traffic moves.